**Porting guide: bringing a Managed Agents prototype from cURL to Go**

You have a shell script that creates a Claude Managed Agents environment with cURL, and you want the same thing in the Anthropic Go SDK. Converting the JSON keys into Go-looking identifiers is the wrong method. Go method, namespace, type and field names cannot be reliably derived from a cURL request, nor from an SDK for another language. Take them from the Go SDK repository or the relevant documentation page.

Three conventions help you recognize the right names once you are looking there.

**The `Beta` namespace.** Managed Agents resources hang off `client.Beta`, as in `client.Beta.Agents` and `client.Beta.Environments`. Parameter types begin with the same word: `anthropic.BetaEnvironmentNewParams` and `anthropic.BetaSessionNewParamsAgentUnion` are two examples.

**Union structs.** Where a parameter accepts alternative shapes, Go gets a struct with the suffix `Union`. You select a shape by setting a field that starts with `Of`, such as `OfCloud`, `OfLimited` or `OfString`.

**Value helpers.** Values in these structs are wrapped with functions such as `anthropic.String(...)` and `anthropic.Bool(...)`.

The configuration of a cloud environment shows the conventions together:

```go
config := anthropic.BetaEnvironmentNewParamsConfigUnion{
    OfCloud: &anthropic.BetaCloudConfigParams{
        Networking: anthropic.BetaCloudConfigParamsNetworkingUnion{
            OfLimited: &anthropic.BetaLimitedNetworkParams{
                AllowPackageManagers: anthropic.Bool(true),
            },
        },
    },
}
```

This value goes into the `Config` field of `anthropic.BetaEnvironmentNewParams`. Filling `OfCloud` is what marks the environment as a cloud one, and everything about its network belongs under `Networking` inside `BetaCloudConfigParams`.

The conventions are an aid to reading, and any name you have not seen in Go still needs to be checked before use.